# Worked example: an NDA with two problems under triage-nda

Suppose a sales team runs `/triage-nda`, the NDA screening skill in the Legal plugin of Anthropic's knowledge-work-plugins repository, on a mutual non-disclosure agreement. The draft bars soliciting employees and has no independent development carveout, meaning an exception for information a party develops on its own. The skill lists both conditions under RED, its full legal review class.

The report template first has Claude mark each criterion PASS, FLAG or FAIL in a Screening Results table, with notes on items such as Mutual Obligations, Definition Scope, Term and Standard Carveouts. Each problem then gets a block under Issues Found:

```
### [Issue 1 -- YELLOW/RED]
**What**: [description]
**Risk**: [what could go wrong]
**Suggested Fix**: [specific language or approach]
```

**The missing carveout.** The skill says an NDA must exclude information independently developed without reference to or use of the disclosing party's confidential information. The risk it identifies is a claim that internally developed products or features were derived from the counterparty's confidential information. The fix is to add the standard carveout.

**The non-solicitation clause.** The skill regards this provision as out of place in an NDA and suited to employment, M&A or specific commercial agreements. The fix is complete deletion. If the counterparty insists, the clause is limited to targeted solicitation rather than general recruitment, with a 12-month term.

A Recommendation and numbered Next Steps close the report. Because the result is RED, Claude is told to summarize the issues briefly for the reviewer and, if the company has defined routing rules, to identify who or which role should review; YELLOW results get the same treatment. If the company has a standard form NDA, Claude recommends sending it as a counterproposal.